**Where's the admin toggle for Cowork projects? I've looked all over settings. Also, where does the project data end up?**

You won't find a toggle, because there isn't one. On Claude Team and Enterprise plans with separate Chat and Cowork options, projects come with Cowork: everyone who has Cowork can use them, and they have no admin controls of their own. A project groups related tasks and holds its own files, links, instructions, and memory.

Storage depends on where the session runs. With local sessions, where Claude works on the member's own computer, project data stays on that computer. With sessions in the cloud, which run on Anthropic's infrastructure, projects are saved with the member's Claude account.